The accessibility standards in the applying-brand-guidelines skill's sample REFERENCE.md, in Anthropic's claude-cookbooks GitHub repository, set color contrast rules for the made-up Acme Corporation. Body text needs a contrast ratio of at least 4.5:1, and large text needs at least 3:1. Two color pairings are specified as well: text on a white background uses Acme Navy (#003366), and text on a blue background uses white (#FFFFFF).